# Exercise: complete a Python compaction trigger

**Setup.** A chat loop uses the Claude Python SDK, Claude Opus 5.6, prompt caching and on-demand compaction, the beta feature (`compact-2026-09-04`) that returns a summary block in place of a reply. A turn has just completed with this `usage`: `input_tokens` 900, `cache_read_input_tokens` 61,000, `cache_creation_input_tokens` 4,000, `output_tokens` 1,100. The application's limit, chosen below the model's context window, is 60,000 tokens.

**Question 1: should it compact?** Yes. With caching, `input_tokens` reflects only the tokens past the final cache breakpoint, so input plus output (2,000) understates the size. All four fields total 67,000. Sending the messages to the token counting endpoint is another way to get an estimate. The timing is allowed, because a compaction request may follow any completed turn.

**Question 2: what guards the history swap?**

```python
summary = client.beta.messages.create(
    model="claude-opus-5-6",
    max_tokens=16000,
    system=SYSTEM,
    betas=["compact-2026-09-04"],
    messages=history,
    compaction={"type": "summarize"},
)
if summary.stop_reason == "compaction":
    history = [{"role": "assistant", "content": summary.content}]
```

The `stop_reason` test does. A summary exists only if the summarization call ended normally with text and without a tool call. Other endings still return a 200, with empty `content`.

**Question 3: which resend fits which `stop_reason`?**

- `"max_tokens"`: the summary was truncated, so raise `max_tokens`.
- `"model_context_window_exceeded"`: the summarization prompt did not fit, so shorten `instructions` or send fewer messages.
- `"tool_use"`: the model called a tool, so send `instructions` that prohibit tool calls.

**Question 4: is a call without a summary free?** No. It is billed and listed in `usage.iterations`, showing zero usage only when no call could be made. The loop may keep its history and compact later.